`aws-external-anthropic.amazonaws.com` is the AWS service principal that your key policy allows when you use a customer-managed key with Enterprise Frontier Safeguards (beta) on Claude Platform on AWS. After the key takes effect, CloudTrail records `Encrypt` or `Decrypt` calls on it, though not one for every request. Each call that doesn't come from your team should carry that principal in `userIdentity.invokedBy`. If you see another caller, contact your Anthropic account team.